**Q: If I run link-review from claude-cookbooks on a couple of files, it sticks to those and doesn't go hunting through the rest of the repo, right?**

Right, that is what it is told to do. The command file `.claude/commands/link-review.md` in anthropics/claude-cookbooks opens its instructions with a line marked as important: "Only review the files explicitly listed in the prompt above. Do not search for or review additional files."

The scope of a review is therefore set by the prompt. If the prompt lists two changed files, Claude is instructed to check the links in those two files and to leave every other file in the repository alone, neither looking for more files nor reviewing them.